The `search-strategy` skill in the enterprise-search plugin, from the GitHub repository anthropics/knowledge-work-plugins, gives Claude a firm rule on execution: "Always execute searches across sources in parallel, never sequentially." Sources here are the connected tools, such as chat, email and wikis. According to the skill, the total search time should be roughly equal to the slowest single source, not the sum of all sources.